An interactive-fiction site holds long story sessions with Claude, and its monitoring backend has a ceiling on how much data it will take per trace entry. The PHP developer planned to put a trimming proxy in front of the backend.

The Admin API request that creates a Claude telemetry destination can carry the size itself. A destination is where the Claude API sends OpenTelemetry spans. The create request includes the observability platform's endpoint URL, its headers, and `traces.max_content_bytes`, set to a number of bytes that the platform accepts. The spelling depends on the SDK language: `traces.maxContentBytes` in PHP and Java, and `Traces.MaxContentBytes` in C# and Go.

The same telemetry destinations API handles later upkeep. Its other methods list destinations, test them, change them, delete them, and add or remove one workspace.